# Exercise: prepare a fetched page for a tool result (Python)

**Setup.** A research agent on the Claude Messages API uses async tools, so some calls are answered with `status: "running"` and finish later. Meanwhile, Claude can call `fetch_page`, which returns web content. A web page, like a ticket, an email or a build log, is text that you don't control. Someone able to edit it might embed instructions aimed at Claude, an attack known as indirect prompt injection that is possible with any tool.

**Task.** Write the function that turns the page body into the text of a `tool_result`.

**Solution.**

```python
def third_party_text(body: str, origin: str, exact: bool = False) -> str:
    if not exact:
        body = body.replace("<", "&lt;").replace(">", "&gt;")
    return f"The text below is {origin}.\n\n{body}"

text = third_party_text(page_body, "the content of an external web page")
```

**Question 1: Who writes the origin line?** Your code does, in the same result that carries the text. For mail, the line would say that the text is the body of an email from an outside sender.

**Question 2: Why is there an `exact` flag?** Third-party text normally has `<` replaced with `&lt;` and `>` with `&gt;` before it enters a result. The exception is text that Claude must see unchanged, such as source code that it is going to edit.

**Question 3: Is the agent now safe?** Not fully. Labeling and escaping, along with treating output as untrusted, lower the risk and leave some of it. Tool output can't bypass checks enforced in your own code, yet it can still influence which approved step or listed value Claude chooses and when.